`session.status_idle` ends the stream-before-send shell loop for Anthropic's `ant` CLI the first time it appears, and `session.status_terminated` ends it too. That loop opens the event stream of a Claude Managed Agents session (beta), sends a message and reads events. It also stops on an idle that is waiting on the user, marked by `stop_reason.type: requires_action`, such as a tool call paused for approval. A paused call like that can be answered with `ant beta:sessions connect`.